To approximate how many tokens a Claude conversation occupies before the next user message, add three usage numbers from the latest response: `usage.input_tokens`, `usage.cache_read_input_tokens` and `usage.output_tokens`. A cache-read count above zero is taken as a sign that prompt caching was used. The Claude Cookbook's "Session memory compaction" recipe does this with the Anthropic Python SDK in `TraditionalCompactingChatSession.chat()`, storing the sum in `current_context_window_tokens`. It reads the cache figure with a fallback to zero:

```python
cache_read = getattr(response.usage, "cache_read_input_tokens", 0) or 0
```